**MCP Tasks: billing**

An MCP Task in Claude Managed Agents incurs session runtime charges for as long as it runs. The task is a background job in which an MCP server carries out a long call, and it can run for up to 24 hours. Anthropic set out this billing rule in its December 9, 2026 announcement of the MCP Tasks beta.